Franchise owners of a pet-grooming chain build their own booking assistants on a gateway that headquarters operates. One owner's code summarizes old chats and tries to send `"drop_block"`, one of the two ways to handle a kept turn whose thinking fails the Claude API's prefix check after a summary. The choice never reaches the API.

Headquarters wrote the gateway to pass only fields it knows. For Claude models with preserved thinking, such as Claude Sonnet 5.6, that filter removes the option from every user unless two entries are added:

- the request field `thinking.block_binding`
- the beta `thinking-binding-controls-2026-08-01` inside the `anthropic-beta` header

Both entries are needed. Allowing the field while removing the beta header is no partial fix, because such a request gets a 400 error.